**Can a customer set a $5,000 USD monthly limit on a Linked billing app?**

Yes, provided the app is live. At that stage there's no practical upper bound on the amount, no figure is prefilled, and the customer may skip setting one. The same $5,000 USD entry wouldn't be allowed while the app is in testing, in review, or not approved, when $50 USD is the ceiling. The amount in question is the customer's spend cap, which the approval page of the Claude Platform OAuth beta calls a monthly spend limit.